**How do I tell whether Linked billing makes sense for my product, and does my own company have to qualify?**

Start with who your users are. Linked billing, a beta feature of Claude Platform OAuth that lets customers pay for Claude usage in your product, suits products where most users are Claude Platform customers who have a Claude organization of their own.

Your company has a requirement to meet as well. To offer Linked billing, your organization must pay Anthropic directly, and that means either prepaid credits or invoiced billing. Without one of those direct payment arrangements, your organization can't offer the feature.